# Planning checklist: a web research agent leaving Claude Opus 4.6 for Claude Opus 5.6

Consider an agent on the Claude API that gathers information from websites over many tool calls. It runs on Claude Opus 4.6, carries heavy traffic, and forces a status message after every three tool calls. Four items belong on its migration plan.

- **Evaluate the browser use tool.** The tool handles tasks inside webpages, and Claude Opus 5.6 supports it. Migrations from Claude Opus 4.7, 4.6, 4.5 and 4.1 all pick up this capability, which suits an agent whose work happens on web pages.

- **Retire the status schedule.** During long agentic tasks, Claude Opus 5.6 writes updates without being forced. Remove the three-call counter and ask for progress updates in the prompt. Code that comes from Claude Opus 4.5 or 4.1 gets the same advice.

- **Check for a Priority Tier commitment.** Claude Opus 5.6 has no Priority Tier support. An organization with a commitment that moves from Claude Opus 4.8, 4.7, 4.6, 4.5 or 4.1 has to arrange capacity for the new model separately.

- **Schedule the traffic shift in steps.** Claude Opus 5.6 and Claude Opus 5.5 share one set of rate limits on the Claude API, and that covers any custom limits. If the organization already runs other workloads on Claude Opus 5.5, the agent's traffic falls under the same limits. The ramp limit is separate and belongs to Claude Opus 5.6 alone, so a large volume should be increased gradually and not switched in a single cutover.